**Q: For a Zoom bot that falls back between recording types, which SDK calls check whether each type is allowed before starting it?**

Each method has a paired check in the `startRecordingWithFallback` example from the Zoom plugin's Meeting SDK Bot (Linux) guide. All calls are made on an `IMeetingRecordingController`, and the check must return `SDKERR_SUCCESS` before the start call runs:

- Raw: `CanStartRawRecording()`, then `StartRawRecording()`
- Local: `CanStartRecording(true)`, then `StartRecording()` with a timestamp and a local file path
- Cloud: `CanStartCloudRecording()`, then `StartCloudRecording()`

Here is the local step, where `ctrl` is the controller:

```cpp
if (ctrl->CanStartRecording(true) == SDKERR_SUCCESS) {
    SDKError err = ctrl->StartRecording(
        chrono::system_clock::now(),
        "/tmp/bot_recording.mp4"
    );
    if (err == SDKERR_SUCCESS) {
        cout << "[RECORDING] Using local recording" << endl;
        return;
    }
}
```

The start call's result is tested as well, so a failure at either point moves on to the next method.